`acceptEdits` is a Claude Code permission mode, passed as `--permission-mode acceptEdits`. Under it, Claude writes files without a permission prompt, and Claude Code auto-approves common filesystem commands such as `mkdir`, `touch`, `mv`, and `cp`. The actions that no mode auto-approves still apply. Other shell commands and network requests, apart from the read-only command set, still need an `--allowedTools` entry or a `permissions.allow` rule.

```bash
claude -p "Apply the lint fixes" --permission-mode acceptEdits
```